Formulas come last when Claude lays out a Discounted Cash Flow model in Excel. Before them, the row position of every section is fixed, then all headers and labels are entered, followed by the section dividers and blank rows. The formulas then refer to those locked positions and are checked right after creation. This sequence is the model layout planning rule of the dcf-model skill, found in the model-builder agent plugin of Anthropic's financial-services repository.